**Example selection for a Claude prompt**

Example selection is the step of deciding which sample input/output pairs go into a prompt for Claude. Two guidelines apply. Pick representative examples that cover your most important use cases, and include corner cases, the tricky inputs that might trip up the model. A sarcastic tweet in a sentiment classification prompt is one such corner case.